When `/claude-api build-eval` (a `claude-api` skill command) builds an eval, the exact form of the eval matters much less than two reactions from the person who owns the Claude app. Looking at the input examples, the owner should say "yes, those are the cases I care about." Looking at the grades given to the app's outputs, the owner should say "yes, that's measuring the right thing."